**Filling in an availability table for my architecture review. Where does Claude's structured outputs feature run, and at what maturity on each?**

The maturity column is simple: structured outputs, which has Claude return JSON matching a schema, is stable on all seven supported platforms. Grouped by provider, they are:

- **Direct:** Claude API
- **AWS:** Amazon Bedrock, Amazon Bedrock (bedrock-runtime), and Claude Platform on AWS
- **Google Cloud:** Claude Models on Google Cloud (Anthropic managed) and Claude Models on Google Cloud (Google managed)
- **Microsoft:** Microsoft Foundry

Give AWS three rows and Google Cloud two, because each of those offerings carries its own stable status.